A product manager at a genealogy research assistant asks when the old Amazon S3 bucket will finally be empty. The bucket was customer-owned storage for Enterprise Frontier Safeguards (EFS), a beta on Claude Platform. Its storage destination has been deleted and Anthropic's IAM roles have been removed, yet objects remain.

The developer's answer depends on the kind of data:

| Data in the bucket | When it leaves |
| --- | --- |
| Transcripts and Safety Cases | When the bucket's lifecycle rules expire them |
| Sealed Safety Data | When the bucket's owner deletes it |

Taking the bucket off workspaces doesn't clear the first group, and removing Anthropic's access doesn't clear the second. If the team wants the Sealed Safety Data gone now that access is removed, deleting it is the team's own task.